# pip or uv for tau2-bench: A Comparison

The τ-bench setup guide for Anthropic's Picking the Right Model workshop supports two installers for Sierra's tau2-bench benchmark. When Claude Code runs the setup, it is told to confirm the choice up front with the `AskUserQuestion` tool, in the same call that settles where to clone the repo, so that it runs the matching commands and prefixes `tau2` with `uv run` if needed.

| Step | pip | uv |
|---|---|---|
| Environment | `python3 -m venv .venv`, then `source .venv/bin/activate` | Managed by `uv` itself |
| Install | `pip install -e .` | `uv sync`, replacing the venv and pip steps |
| Add a dependency | `pip install` in the active venv | `uv add <package>`, which persists in the lockfile and survives `uv sync` |
| Execute | `tau2` from the venv | `uv run tau2 ...` or `uv run python ...` |

On the pip path, a fresh virtualenv prevents conflicts between tau2's pinned dependencies and the global Python. Success is signalled by a last line reading `Successfully installed ... tau2-1.0.0`, even when a red dependency resolver error about unrelated packages appears above it. On the uv path, a dependency is verified with `uv run python -c "import X"`, not with whichever `python3` the shell resolves.

The two columns must not be mixed. The guide separates tools that manage their own environment (`uv`, `poetry`, `hatch`, `conda`) from tools that mutate whatever environment is active (`pip`, `conda install`). Combining them silently installs into the wrong place, and nothing complains at install time; an import error turns up later. Its rule is to install, execute and verify through one path, because "a package that imports fine in one environment proves nothing about another."